**Test users only: what the setting means for testers**

**Test users only** is one value of **Who can link**, a setting on the **Settings** tab of an OAuth app for signing in with Claude (beta). Under this value, a tester's email address needs to be on the app's **Test users** list. When a tester reports being unable to sign in and the setting reads this way, put their address on that list in the Claude Console.